**Our multi-tenant connector is in Claude's directory and it's Verified, so file transfers should work, right? They don't, and I can't see what we missed.**

If your listing uses a URL pattern, that's the reason. Claude doesn't transfer files for a listing in Anthropic's connector directory that uses per-tenant URLs, such as `{tenant}.mcp.example.com`, where each user enters their own MCP server URL when connecting. The **Verified** label is the condition for publishing such a listing, and it doesn't turn file transfers on.

File transfers work, where available, for a directory listing that meets the file transfer requirements. Moving customers to a custom connector, meaning a server added to Claude by entering its URL, won't get around this, because file transfers aren't available for custom connectors either.